The Zoom Commerce order endpoints are split across two granular OAuth scopes in `granular-scopes.md`, the Zoom plugin's reference in Anthropic's knowledge-work-plugins repository. `zoom_commerce:read:order:admin` gets order details by order reference ID and gets all orders for a Zoom partner. `zoom_commerce:write:order:admin` creates a subscription order for a Zoom partner, and it is also the scope listed for previewing delta order metrics and subscriptions in an order.